A team runs a migration agent that ports a legacy billing system to a new framework. Left alone overnight, it loops through hundreds of tool calls, and total token consumption keeps climbing. Killing the process at a fixed hour leaves half-edited files and no report.

Threshold compaction on the Claude Messages API (beta, header `compact-2026-01-12`) offers a checkpoint for this. It summarizes older context once input tokens reach a set threshold, and it is enabled with a `compact_20260112` edit. Three pieces together enforce a total token budget. The edit's `trigger` sets the threshold. Setting `pause_after_compaction` to `true` makes the API stop after writing the summary. A counter in the application records each compaction. The count gives an estimate of cumulative usage, so once the budget is reached the application can have the task concluded gracefully.